**Telling throttling, load and timeouts apart for the advisor**

*Our dashboard lumps every advisor hiccup into "busy." I'd like separate buckets for being throttled, capacity problems and slow calls. Does the Claude API distinguish them?*

It does, with three values of `error_code`. The advisor tool (beta, header `advisor-tool-2026-03-01`) runs a server-side sub-inference on the advisor model whenever the executor, your main model, asks for guidance. If that sub-inference was rate-limited, you get `too_many_requests`. If it ran into capacity limits, the code is `overloaded`. If it timed out, you see `execution_time_exceeded`.

All three arrive inside the `advisor_tool_result` block, in content of type `advisor_tool_result_error`. The Messages API request doesn't fail, and the executor proceeds without further advice, so your dashboard has to read the block and not the HTTP status.